The inventory database of a regional brewery answers only on the company's private network. Its developer has been exporting nightly dumps so that a stock-forecasting agent can read them, and the numbers are always a day old.

Claude Managed Agents (beta) has a self-hosted sandbox for this case. The agent loop runs on Anthropic's orchestration layer, while tool execution, meaning bash commands, file operations and code, moves into the brewery's own infrastructure or VPC. The environment is declared like this:

```
config:{type:"self_hosted"}
```

The setup uses `ANTHROPIC_ENVIRONMENT_KEY`, and a worker has to run on the brewery's side. There are two ways to start it. From the SDK, call `EnvironmentWorker.run()`. From the `ant` CLI, run:

```
ant beta:worker poll
```